# The `anthropic_compliance_settings` resource

The Anthropic Terraform provider, kept in the GitHub repository anthropics/terraform-provider-anthropic, manages an Anthropic organization and its Claude Managed Agents resources as code. It is public beta software, and Anthropic warns that breaking changes may require updates to a configuration. One of its resources, `anthropic_compliance_settings`, controls whether the Compliance API is turned on for the organization.

The schema is small. It has a single required argument, `state`, listed with the type Attributes, and the value given to it turns the Compliance API on or off. Inside `state` are two optional nested attributes, `enabled` and `disabled`. Neither has any fields of its own, so each is written as an empty object. The on position is `state = { enabled = {} }`, and the off position is `state = { disabled = {} }`. The choice is expressed by the name of the nested attribute, and nothing goes between the inner braces.

The provider's documentation gives this example, which turns the Compliance API on:

```terraform
resource "anthropic_compliance_settings" "example_compliance_settings" {
  state = { enabled = {} }
}
```

Here `anthropic_compliance_settings` is the resource type, `example_compliance_settings` is the name given to this instance, and the `state` line is the whole body of the block.

The off position carries a warning. Turning the Compliance API off stops activity recording, and the events missed as a result can't be recovered. Changing one word in the block, from `enabled` to `disabled`, and applying it therefore leaves a permanent gap in the record.